**Worked example: adjusting the security review workflow**

A team uses the GitHub Action anthropics/claude-code-security-review, which has Claude Code review pull requests (PRs) for vulnerabilities. It wants two directories, `docs` and `examples`, left out of scanning, and it wants to allow 30 minutes for analysis. Starting from the README's Quick Start, the team edits `.github/workflows/security.yml`:

```yaml
name: Security Review

permissions:
  pull-requests: write  # Needed for leaving PR comments
  contents: read

on:
  pull_request:

jobs:
  security:
    runs-on: ubuntu-latest
    steps:
      - uses: actions/checkout@v4
        with:
          ref: ${{ github.event.pull_request.head.sha || github.sha }}
          fetch-depth: 2

      - uses: anthropics/claude-code-security-review@main
        with:
          comment-pr: true
          claude-api-key: ${{ secrets.CLAUDE_API_KEY }}
          exclude-directories: docs,examples
          claudecode-timeout: 30
```

Everything above the last two lines matches the Quick Start: the `pull_request` trigger, the `ubuntu-latest` runner, read access to contents, write access to pull requests for commenting, and a checkout step at `fetch-depth: 2` ahead of the review step.

The first added line uses `exclude-directories`, which expects a comma-separated list and has no default. The second raises `claudecode-timeout` from its default of `20` minutes to 30.

Other settings keep their defaults. Because `claude-model` is absent, the review uses `claude-opus-5-6`, which is Opus 5.6. Since `upload-results` is also absent, it stays `true` and results are uploaded as artifacts. The line `comment-pr: true` repeats that input's default, so findings are commented on the PR.

The team can read two outputs from the action: `findings-count` for the total number of security findings, and `results-file` for the path of the results JSON file.